A podcast platform has a fresh Claude workspace for show-note generation and wants to cap it for the first time. Listing that workspace's limits gives the developer no entry for the model group, so there is no identifier to put in the update call.

The Rate Limits API's workspace list endpoint returns only existing overrides by default, so an untouched group is absent. Calling it with `include_inherited=true` returns the groups you can set limits for, each with its `rate_limit_id`. In the Python SDK, with Admin API credentials:

```python
client = anthropic.Anthropic()

rate_limits = client.organization.workspaces.rate_limits.list(
    "wrkspc_01JwQvzr7rXLA5AGx3HKfFUJ",
    include_inherited=True,
)
```

The chosen entry's `rate_limit_id` then goes into `POST /v1/organizations/workspaces/{workspace_id}/rate_limits/{rate_limit_id}`. That setting step isn't available on Claude Platform on AWS.